To tell the attorney that a cited deposition rule still needs checking for currency, one line near the top of a deposition outline carries the marker `[UNCERTAIN — verify currency]`. The rules listed on that line, each with a pinpoint cite, can be FRCP 30, a state rule, a local rule or a standing order. The line is the "Applicable deposition rules" field in the template used by `/deposition-prep`, a skill in Anthropic's litigation-legal plugin (claude-for-legal repository).